Because the test suite of a language-learning app takes minutes, its developer drafts a second, "background" copy of the test tool for Claude to choose.

No copy is needed. With async tools on the Claude Messages API, `tools` holds the custom tool in its ordinary form plus the wait tool, which Claude calls when it has nothing to do or say until a result arrives:

```json
[
  {
    "name": "run_tests",
    "description": "Run the test suite of one package. A run takes minutes.",
    "input_schema": { "type": "object", "properties": { "package": { "type": "string" } }, "required": ["package"] }
  },
  { "type": "wait_20261101", "name": "wait" }
]
```

The definition of `run_tests` plays no part in making a call async. The application does that by answering with a `tool_result` block whose `status` is `"running"` and sending another block for the same call later. This works on Claude Opus 4.8 and newer models, such as `claude-opus-5-6`, with no beta header of its own.